**Keys of the `routes` map**

`routes` in the MCP tunnel proxy (Claude Platform, research preview) is a flat `map[string]string`, not a list. A key is either a full hostname or a bare subdomain such as `wiki`. Bare subdomains need `tunnel_domain`, the base domain assigned to the tunnel:

```yaml
tunnel_domain: <tunnel-domain>
routes:
  wiki: http://10.0.0.12:8080
```

When `tunnel_domain` is empty, every key must be an exact full hostname.